An escape-room designer uses an in-house tool to check whether puzzle chains are solvable. The tool, on Claude Sonnet 4.6, shows a text box where staff type how many tokens the model may spend reasoning, and nobody knows what number to enter.

That box reflects extended thinking, the manual mode from earlier Claude models in which the developer sets `budget_tokens`. On Claude Sonnet 4.6, extended thinking is deprecated. The same model supports adaptive thinking, in which the model decides how much to think for each request, steered by the effort parameter.

Moving the tool to adaptive thinking removes the need for staff to guess a token count. The developer drops the `budget_tokens` box and uses effort as the control instead. On the Claude API, the effort default for Claude Sonnet 4.6 is `high`.